**The clear-loser test**

The clear-loser test follows the quick first pass of a Claude latency sweep, a screening of model, effort and thinking configurations on a subset of eval tasks. It drops a configuration in two cases: quality falls under the bar by more than the margin fixed in advance, or it is slower than another by more than the noise while offering no better quality and no lower cost. Separately, one that measures above the per-task cost limit by more than the noise is marked "above your cost limit" and gets no full pass.